A response from the Claude web search tool looks different when Claude searches from code rather than directly. With tool version `web_search_20260209` or later, on Claude 4.6 and later models or Claude Mythos Preview, Claude can run code that trims results before reading them, which is called dynamic filtering. Such a response includes result blocks from the code execution tool alongside the search blocks. To trace a nested search back to the code execution call behind it, read the `caller` field on its `server_tool_use` and `web_search_tool_result` pair.